# How to list plugin marketplaces with curl

List Plugin Marketplaces is an endpoint of the Plugins API, part of the Claude API. It returns the plugin marketplaces that Plugins live in, newest first, covering both the organization's own marketplaces and its members' personal ones. The Plugins API is available to Claude Enterprise organizations only. Claude Platform (Claude Console) organizations and organizations with HIPAA readiness enabled cannot use it.

**Step 1: Pick a key the endpoint accepts.** Use an Admin API key that has the `read:plugins` or `read:org_audit` scope, or a Compliance Access Key that has the `read:compliance_org_data` scope. The compliance scope works only while the Compliance API is enabled. Store the key in the environment variable `ANTHROPIC_API_KEY`.

**Step 2: Send a GET request.** The URL is `https://api.anthropic.com/v1/organizations/plugin_marketplaces`. There is no request body to build, and the basic call passes no query parameters:

```bash
curl https://api.anthropic.com/v1/organizations/plugin_marketplaces \
    -H 'anthropic-version: 2026-10-21' \
    -H "Authorization: Bearer $ANTHROPIC_API_KEY"
```

**Step 3: Check the two headers.** The key travels as a bearer token in `Authorization`. The second header, `anthropic-version: 2026-10-21`, is needed here because the call leaves out `anthropic-beta: ce-plugins-2026-09-01`. That beta header is accepted but optional, and any request sent without it must carry `anthropic-version`.

One more condition applies to a key that has no organization of its own: it must always pass the `organization_id` query parameter, so the bare call above is not enough for it.